Noor keeps clearing an old key by hand on both her Mac and her Linux workstation, yet it returns and Claude Code goes back to charging an API account rather than her Claude subscription. Both machines run zsh, and she finds an export line in `~/.zshrc` on each.

The lasting fix is to delete the `ANTHROPIC_API_KEY` line from that configuration file, because `unset` is only temporary and Claude Code prioritizes an environment key over a subscription. The `sed` command differs by platform. On macOS, it takes an empty `''` argument and is followed by `source`:

```bash
sed -i '' '/ANTHROPIC_API_KEY/d' ~/.zshrc
source ~/.zshrc
```

The Linux version leaves out the empty argument:

```bash
sed -i '/ANTHROPIC_API_KEY/d' ~/.zshrc
```

Noor should restart her terminal after changing environment variables, then run `/status` in Claude Code to see which authentication method is active.